A video processing company runs its agent's tool calls on its own cloud machines. The worker there holds AWS credentials, and tool calls run on the same machine with full access to them. The team's safety review checked only that no Claude API key was exposed.

That review missed a path. In Claude Managed Agents (beta, header `managed-agents-2026-04-01`) with async tools, the agent calls tools from scripts, and a script can act with any credential its calls can use. If those calls can use a self-hosted worker's AWS or Google Cloud credentials, the script can confirm its own call, which defeats the team's approval step.

The team should run tool calls where they can't reach the worker's cloud credentials. That place must also keep tool calls away from the cloud metadata server.